What reaches your inference provider when agent sessions on a self-hosted Claude Managed Agents server are reviewed for risky behavior? The provider receives the content of every session under review. Should a tool have returned a credential in its result during one of those sessions, the credential is sent along with the rest. This transfer happens with each risk detection check.